**Q: My understanding is that when a planned AI practice clashes with our policy, policy-monitor in ai-governance-legal makes you pick a side instead of letting both stand. Is that right?**

Yes. For each conflict, the policy-monitor skill in Anthropic's AI Governance plugin (ai-governance-legal) tells Claude to quote what the current AI policy says, describe what the proposed practice does that conflicts with it, and state which of the two needs to change.

The skill names two outcomes. Usually the practice adjusts to match the policy; otherwise the policy is updated to a defensible new position. Its instruction is to "never silently accept both." The resolution is a recommendation in a draft: the skill does not edit the policy, and a human reviews and approves every change.